**Writing a Claude Desktop on 3P configuration without exporting it**

An administrator who writes the configuration instead of exporting it from Claude Desktop on 3P has four things to state for Claude Models on Google Cloud (Anthropic managed), Anthropic's Claude API billed through Google Cloud, whichever authentication method is used. The Google Cloud project, given by ID or by number (the number is required when the ID has a colon), goes in `inferenceAnthropicGoogleCloudProjectId`. The Claude workspace ID, which begins with `wrkspc_`, goes in `inferenceAnthropicGoogleCloudWorkspaceId`. The type of credential goes in `inferenceCredentialKind`. The provider itself is named by setting `inferenceProvider` to `anthropicGoogleCloud`.